The minimal eval recipe for Claude API cost work has three working parts. Frozen inputs are real requests pulled from production logs or written by hand, and every configuration runs the identical set. A judgment per output marks each result. A runner script executes one configuration per invocation and reports pass rate and cost per task, so a sweep is a loop over configurations. The recipe is the cheapest way to clear a tradeoff lever such as effort or model choice.